Automatic stripping of thinking blocks is the Claude API's default on Opus models before Claude Opus 4.5, Sonnet models before Claude Sonnet 4.6, and all Haiku models through Claude Haiku 4.5. When a developer passes thinking blocks from previous assistant turns back in the conversation history, the API removes them, so no manual removal is needed. The effect is to preserve token capacity in the context window for conversation content.